**From stored IDs to a session with GitHub code**

With an agent, an environment and a vault already created in the beta Claude Managed Agents API, a Java service needs a single request to open a session around a GitHub repository. The agent is created during setup and reused by ID; `agents().create` does not belong in the request path. The vault here contains the GitHub MCP credential. The request is `client.beta().sessions().create(...)` with a `SessionCreateParams` object:

```java
var session = client.beta().sessions().create(SessionCreateParams.builder()
    .agent(agent.id())
    .environmentId(environment.id())
    .asyncTools(BetaManagedAgentsSessionAsyncToolsEnabledParams.builder().build())
    .addVaultId(vault.id())
    .addResource(BetaManagedAgentsGitHubRepositoryResourceParams.builder()
        .url("https://github.com/org/payments")
        .mountPath("/workspace/payments")
        .authorizationToken("ghp_your_github_token")
        .build())
    .build());
```